A Windows user who wants C and C++ code intelligence, diagnostics and formatting in Claude Code can install the clangd language server by either of two routes. Running `winget install LLVM.LLVM` is the command-line route, and downloading from LLVM releases (https://github.com/llvm/llvm-project/releases) is the alternative. Both options are given in the Windows part of the README for clangd-lsp, a plugin in Anthropic's `anthropics/claude-plugins-official` GitHub repository.